`unrestricted` as the `enforcement_status` of a Claude Platform user profile means that the profile shows no open restriction or ban. It doesn't guarantee that requests are accepted. Anthropic can still refuse a request that carries the user profile's ID, for a reason that the enforcement fields don't show. If you ask Anthropic about a refused request, include the request ID and the user profile's ID.